**Q: Why should I care about a `bin/` folder in a Claude Code plugin? And is it handled the same way with the PowerShell tool?**

Claude Code adds the `bin/` directory of every enabled plugin to the `PATH` of the Bash tool's shell. That means Claude's Bash commands can run any executable the plugin placed there, so read every file in the directory before installing. The PowerShell tool behaves differently. A command Claude runs with it gets the plugin `bin/` directories on its `PATH` when the command runs outside the sandbox, and doesn't get them when it runs inside the sandbox. A Bash command that runs a `bin/` executable is a tool call, so your permission rules apply to it.